Porting models to new hardware became routine at one voice AI company after it rebuilt its engineering on Claude, Anthropic's case study reported. Alongside that result came a large replacement of older tooling: roughly 80% of the legacy research stack gave way to an agent-native environment. The group that carried out the replacement was the research team at Deepgram.